**Honestly, I can never remember Git syntax. Can Claude Code handle commits and branches if I just describe what I want?**

Yes. Claude Code makes Git operations conversational, so you type the request at its terminal prompt in everyday words. Two simple ones:

```text
what files have I changed?
```

```text
commit my changes with a descriptive message
```

More complex Git operations work through prompts as well, including creating a branch, viewing history and dealing with conflicts:

```text
create a new branch called feature/quickstart
```

```text
show me the last 5 commits
```

```text
help me resolve merge conflicts
```